**I'm planning a family trip and I'm picky about budget and reviews. With the Booking.com plugin for Claude, I assume I can narrow things down instead of scrolling through every result. Is that right?**

That's right, according to the plugin's listing in the Claude marketplace. You describe the stay you want in a prompt, and you can filter the results by what matters to you. The listing names price, ratings and facilities as examples of such criteria, so budget and ratings both appear among them. A request can be phrased in ordinary language; the listing's examples include a pet-friendly beach house in Miami and a 5-star hotel near the Eiffel Tower.